**Retrieving a Claude Message Batch on Google Cloud, the Anthropic managed option: what URL, what auth, and where does my workspace ID go?**

For Google Cloud (Anthropic managed), the host is `claude.googleapis.com`, and both the project and the workspace ID are part of the URL path. Authentication is a bearer token printed by `gcloud auth application-default print-access-token`:

```bash
curl https://claude.googleapis.com/v1/projects/$ANTHROPIC_GOOGLE_CLOUD_PROJECT/locations/global/workspaces/$ANTHROPIC_GOOGLE_CLOUD_WORKSPACE_ID/invoke/v1/messages/batches/$MESSAGE_BATCH_ID \
    -H 'anthropic-version: 2026-10-21' \
    -H "Authorization: Bearer $(gcloud auth application-default print-access-token)"
```

Notice the structure: project, then `locations/global`, then the workspace, and after `/invoke` the Retrieve a Message Batch path `/v1/messages/batches/{message_batch_id}`. This example sends no `anthropic-workspace-id` header, unlike the Claude Platform on AWS one, which passes the workspace ID that way.